You cleared the grant-related hosts from the old release's `mcp` lists and `CMA_MCP__ALLOWED_HOSTNAMES`, and now the rolled-back self-hosted Claude Managed Agents server fails at startup. A further setting may still name them. When that's the cause, delete the hosts there as well, and delete each entry that the removal leaves with nothing in it. The hosts in question belong to `wag` credentials and authorization servers, used for workload authorization grants (beta).